A site supervisor for a construction company uses Claude mostly on his phone. His manager told him the app lists who to email about getting a seat for a new foreman, but he can't find it anywhere in the mobile app.

His manager meant the internal help contact, the person or team inside an organization whom members contact about access, seats, and features the organization manages. Primary Owners and Owners set it on Claude Team and Enterprise plans. The contact doesn't appear in the Claude mobile apps, which explains the fruitless search. The supervisor needs to open Settings > Account in Claude outside the mobile apps, where he can look for "Your organization's help contact" with the email address and, if one was added, the name. Companies with many phone-first staff may also want to share the address another way.